The computer toolset in the SDKs is one starting point for Claude's computer use tool, which controls a desktop with screenshots, mouse and keyboard. It is a beta class in the Python and TypeScript SDKs for `computer_toolset_20260801`. The SDK runs the loop and the approval callback that you pass, and the driver is either a partner's or one you write in Python or TypeScript. A second starting point is the complete Docker-based reference implementation at `github.com/anthropics/claude-quickstarts/tree/main/computer-use-demo`.